The draft arrived with a rocket emoji in the heading and a line about being written by an AI. Fatima, who runs an engineering blog, had spelled out her rules in the prompt she sent through the Claude API: no mention of AI authorship, no emojis, no clichéd or overly casual language, and a professional, technical tone. She wondered whether she had worded something badly.

Clear wording does not guarantee compliance. With a long prompt carrying many constraints, Claude might still break some of them, so an article can come back using emojis, mentioning AI authorship or sounding unprofessional. The remedy is a chaining workflow, which splits the work into sequential steps. Fatima keeps her first request for writing the article, then sends the draft back to Claude in a second request aimed only at fixing the violations.